**Q: Can I lift regulation citations straight from the regulatory-legal gap tracker into a board report?**

Not without verifying them first. The status report of the gap-surfacer skill, in Anthropic's claude-for-legal repository, carries a warning that its regulation citations were AI-generated upstream by two other skills, reg-feed-watcher and policy-diff, and have not been checked against a primary source. It adds that AI-generated regulatory citations "are sometimes fabricated, misquoted, or stale." Before you close or risk-accept a gap, or cite one in an attestation, board report or regulator response, the report tells you to confirm the underlying rule. The places it names for that check are Westlaw, your firm's research platform, or the issuing authority's website.